**`tenant_restriction_violation` (Claude for Government API error)**

`tenant_restriction_violation` is the error code that Claude for Government returns when a tenant restriction blocks a direct API call. The block occurs when the request carries an `Anthropic-Allowed-Tenant-Ids` header, injected by the network's proxy, and the authenticated tenant is not among the IDs it lists. The response has these values:

- HTTP status: 403
- Error code: `tenant_restriction_violation`
- Message: `Access restricted by network policy. Contact your IT administrator.`